**The shortest declaration for a marina's berth planner**

Boat owners email a marina to change berths, and a developer wants Claude to make the changes in the harbourmaster's desktop planner. Her draft request is full of settings copied from forum posts, and she can't tell which are needed.

The computer use tool on the Claude API is a client toolset: one entry in `tools` whose member tools, such as `screenshot` and `left_click`, her application executes. Only `type` is required:

```json
{ "type": "computer_toolset_20260801" }
```

Three more parameters are optional. `configs` holds per-member settings, `cache_control` sets a prompt caching breakpoint at the toolset definition, and `allowed_callers` takes `["direct"]` and no other value. The entry also follows a set of client toolset rules that it shares with the browser use toolset. Claude Managed Agents doesn't currently offer this tool.